**Resuming a Claude Managed Agents session after running a custom tool**

Your application has run the tool that the agent asked for, and the paused Claude Managed Agents session now needs the output. Take the `id` from the `agent.custom_tool_use` event that made the request, serialize the output with `json.dumps`, and send both back so the session can continue. In the Python SDK, that `id` goes in `custom_tool_use_id`, the sending method is `client.beta.sessions.events.send`, and the event type is `user.custom_tool_result`.

```python
def send_result(custom_tool_use_id, result):
    event = {
        "type": "user.custom_tool_result",
        "custom_tool_use_id": custom_tool_use_id,
        "content": [{"type": "text", "text": json.dumps(result)}],
    }
    client.beta.sessions.events.send(session_id=session.id, events=[event])
```